An endpoint URL for Claude Managed Agents webhooks is subject to three constraints when you register it in the Console under **Manage -> Webhooks**. The scheme has to be HTTPS, the port has to be 443, and the hostname has to be publicly resolvable. An address such as `https://hooks.example.com:8443/webhook` breaks the port rule even though it uses HTTPS.